Claude Sonnet 5.5 and Claude Haiku 5.5 are trained to resist prompt injection that arrives through tool results. This training affects mid-conversation system messages in the Messages API, which are entries with `"role": "system"` appended to the `messages` array partway through a conversation. When such a message sits directly after a tool result, either model might regard it as untrusted text and ignore it. For the end user's own words, the placement that suits these two models is a `text` block after the last `tool_result` in the same `user` message.